A biophysicist at a national lab uses a supercomputer with login nodes, compute nodes and a shared filesystem. He wants to know where to start the assistant and whether files must be shuttled between machines.

Binder Gauntlet, Anthropic's plugin for designing de novo miniprotein binders, describes this setup as the Slurm version of Route B, in which each GPU step becomes a batch job. Claude Code runs on a login node, from a working folder on the filesystem that the compute nodes share. Because inputs and outputs already sit on that shared filesystem, nothing is copied. The design tools are installed in an environment or container that the compute nodes can activate. He records three site details in `TOOLS.md`, the file that tells Claude how to call each tool: the partition, the extra `sbatch` options and the activation line.